An engineering manager reviewing a proposed schedule sees a job that fires every ten minutes and worries it will do a full round of work each time, all day long.

For the On-Call Kit's weather report (repository anthropics/oncall-kit), it will not. Phase 0 of the weather skill is a cadence guard: a deterministic check that decides whether a scheduled firing does anything at all. Most firings exit after two reads and post nothing. The guard works from target gaps written into the routine in `templates/routines.md`:

```
Its Phase 0
is the cadence guard — target gap {{10 min}} when a page-severity incident
is open, {{60 min}} when quiet — so most firings exit in two reads.
```

Both numbers are placeholders: 10 minutes during an open page-severity incident, 60 minutes when things are quiet. By the kit's rough estimate, an early exit costs a few hundred tokens.